**I've written a moderation prompt with definitions for each category. What does the request to Claude look like in the Python SDK, and which model does Anthropic's example use?**

Anthropic's definitions-based content moderation example uses Claude Haiku 4.5, with the model ID `claude-haiku-4-5-20251001`, chosen for lower costs. It sends the whole prompt as a single user message and sets `max_tokens` to 200:

```python
response = client.messages.create(
    model="claude-haiku-4-5-20251001",
    max_tokens=200,
    messages=[{"role": "user", "content": assessment_prompt}],
)
```

In this call, `client` is your Python SDK client. The variable `assessment_prompt` is the string containing the message to check, the unsafe categories with their definitions, and the instruction to answer with only a JSON object.